Some financial systems sort accounts into their own household groups, and such a group can suggest further accounts worth showing to an advisor. An account grouped with one the advisor already confirmed may be offered as a candidate, carrying a label that names the grouping. The system's grouping does not decide anything, since the advisor still says which accounts belong. Anthropic's Claude for Financial Advisors plugin sets out this treatment in `partials/rules/account-only-systems.md`.